An app that wants a Zoom cloud recording with the shared screen in it has two file types to look for: screen share with the speaker is `shared_screen_with_speaker_view`, and screen share with the gallery is `shared_screen_with_gallery_view`. Speaker view alone is `active_speaker`, and gallery view alone is `gallery_view`. The Zoom plugin for Claude (anthropics/knowledge-work-plugins) lists these four in its REST API recordings reference, among the several file types a recordings response includes.